No readable copy of the prompt and response, known as a Transcript, exists for a batch, which leaves an organization's team unable to review batched Claude requests. That limit applies to the Batch API in a workspace on Enterprise Frontier Safeguards (EFS, in beta), and some organizations can't use the Batch API in such a workspace in the first place. Both groups have the same way forward: submit every request separately through the Messages API.